**How many images fit in one request, and how large they can be**

Twenty images is the ceiling for one request, and images in earlier messages of that request use up the same allowance as images in the newest message. A request whose history already carries 15 images therefore has room for 5 more. Each picture also has to stay within 3.75MB, and neither its height nor its width may exceed 8000px. These figures are the image handling limits that the Claude Academy course "Claude with Amazon Bedrock" lists for sending images to Claude.